**Q: Tried `--fork-session` on a cloud session and got an error. Did my message go through anyway?**

It didn't. Claude Code's `--fork-session` flag cannot fork a cloud session, and the attempt fails with this message:

```
--fork-session can't fork a cloud session, so nothing was opened or sent
```

The second half of the message answers your question: Claude Code opened nothing and sent nothing, so the cloud session never received your message and the command created no fork. This is a limit of the flag, so running the same command again returns the same error. To send your message to the cloud session, leave `--fork-session` out of the command.